A marketing coordinator writes long briefs for Claude: brand history, past campaigns, audience notes, and somewhere around the eighth paragraph, the request that the copy use a warm, informal tone. She wants that request followed reliably and isn't sure where it should go.

The practical advice for prompting Claude is to put the most important instructions at the beginning and end of the context, meaning the whole body of text she supplies. Large language models tend to weight the edges of a long context more heavily, an effect behind context degradation, in which added material can make answers worse. She should not rely on the model to give equal weight to everything in between. Her brief could follow this layout:

```text
Write in a warm, informal tone.

[brand history, past campaigns, audience notes]

Reminder: write in a warm, informal tone.
```